**Reusing existing tool definitions with Claude async tools**

*I already have working custom tool definitions. If I make one of them run in the background, do I have to rewrite it as some async tool type?*

In Anthropic's example loop for the Messages API, the background tool has the ordinary custom shape: `name`, `description` and `input_schema`. The slow `run_tests` and the quick `list_packages` are declared alike, and the wait tool is added beside them. In Python:

```python
tools = [
    {
        "name": "run_tests",
        "description": "Run the test suite of one package. A run takes minutes.",
        "input_schema": {
            "type": "object",
            "properties": {
                "package": {"type": "string", "description": "The name of the package"}
            },
            "required": ["package"],
        },
    },
    {
        "name": "list_packages",
        "description": "List the packages in the repository.",
        "input_schema": {"type": "object", "properties": {}},
    },
    {"type": "wait_20261101", "name": "wait", "max_wait_seconds": 600},
]
```

The loop's code puts `run_tests` in the background, on a model that supports async tools.